**Q: If I ask Microsoft Ads Optimizer for a test of two landing pages, it sets the test live for me, doesn't it?**

It doesn't. The microsoft-ads-experiments skill designs controlled Microsoft Advertising experiments, and the listing specifies that it does so "without launching any campaign." Landing pages are one of four things its experiments can test, along with bidding, messaging and targeting. The skill belongs to Microsoft Ads Optimizer, the plugin by Automations.app in the Claude marketplace, whose 11 agent skills are all read-only.